If dose questions could plausibly reach a product built on the Claude API, its system prompt needs instructions that tie a child's over-the-counter dose to the medicine's label, so that Claude does not answer from memory. Developers do not draft these instructions themselves. They check which model the application calls, such as Claude Sonnet 5.6 or Claude Haiku 4.5, take Anthropic's text for that model and paste it in unchanged. The pasted text is a `<medical_guidance>` section known as the medication dosing block.